Rubrik Agent Cloud integrates with the Claude Compliance API to help organizations control how Claude is used at work. Teams can see who is using Claude, review activity when needed, and flag risky behavior. They can also use Rubrik SAGE to create policies in natural language that route alerts to their security tools. The Compliance API is available to Claude Enterprise plans and Claude Platform customers.